**A conversation with a new hire about auto-paging**

*New hire:* Our services are in Go, Java and C#. Is there one method name that fetches all members from the Claude Admin API?

*Lead:* No. Each SDK release from August 26, 2026 on has the Admin API under its beta accessor, and each can auto-page, meaning that it requests further pages while you loop. The names vary.

*New hire:* Start with Go.

*Lead:* The choice is in the method itself: `client.Beta.Organization.Users.ListAutoPaging(ctx, params)`. You build `params` as `anthropic.BetaOrganizationUserListParams{Limit: anthropic.Int(10)}`, and the other Admin API param types follow that naming. Then you move with `.Next()` and read with `.Current()`.

*New hire:* Java looks different in our repository.

*Lead:* There you call `list` and attach the pager afterwards. `UserListParams.builder().limit(10).build()` creates the params, with builders imported from `com.anthropic.models.beta.organization.*`. The loop is `for (var user : client.beta().organization().users().list(params).autoPager()) { /* ... */ }`.

*New hire:* And C#?

*Lead:* PascalCase throughout: `client.Beta.Organization.Users.List(new() { Limit = 10 })`. Take the page that it produces and write `await foreach (var u in page.Paginate())` to cover all pages.

*New hire:* What if another team hands me code in a language that we don't use?

*Lead:* Look for its marker. Python simply loops over the iterator that the list call returns, and TypeScript uses `for await`. Ruby has `.auto_paging_each`, Rust has `.auto_pager()`, and PHP has `->pagingEachItem()`, available from version 0.55.0.